To check an agent's work, a developer at a solar-panel installer has been asking the agent itself to name the files from its site-survey run and then copying the answer into a ticket. A direct command would be quicker and could go into a shell script.

The agent runs on Claude Managed Agents, a beta product in which every run is a session with its own container as workspace. The `ant` CLI lists one session's files with `ant beta:files list --scope-id`. The command must carry `--beta managed-agents-2026-04-01` as well, because filtering a Files API listing by `scope_id` requires that beta header even though the Files API is otherwise out of beta.

```bash
ant beta:files list --scope-id <session-id> --beta managed-agents-2026-04-01
```

Here `<session-id>` stands for the ID of the survey session being inspected.